**Controlling length, terminology and level of a summary by prompt alone**

Someone who needs a shorter summary, one with less technical vocabulary, or a high-level overview in place of fine detail can get there by rewording the prompt. The opposite adjustments work the same way: longer, more technical or lower level. The method is to spell out a framework for Claude to follow in the summarization task, such as a list of aspects of a legal document to cover. In the Claude Cookbook's August 2024 summarization guide, whose examples run on `claude-sonnet-5-5`, this approach is named guided summarization.